**Glean returned 400 with no body. Meaning?**

The request was malformed. The enterprise-search skill's Glean API reference, in Anthropic's claude-tag-plugins repository, gives two typical causes for a `400`: a bad `cursor` (the opaque pagination token from a previous search response) or a missing required field. The empty body is expected, since real Glean usually sends an empty or unstructured body with this status. A Glean-compatible backend may return `{"detail": "..."}` instead. With no message to read, check the request itself: confirm that any cursor was passed back verbatim and that required fields, such as `event` and `trackingTokens` on `/rest/api/v1/feedback`, are present.